A freelance consultant has finished the instructions for a moving company's phone agent, which goes live on Monday. After many edits he worries that one paragraph now disagrees with another, and that he never said when a caller should be passed to a person.

The Synthflow plugin for Claude includes a skill for this stage, called prompt-review. It checks a voice-agent prompt before deployment and looks for contradictions, missing context, tool/action alignment and escalation gaps. His two worries match the first and last items on that list. The plugin connects Claude to the Synthflow AI voice-agent platform through Synthflow's hosted MCP server, so he can ask Claude to review the prompt ahead of launch. Auditing the calls that the agent takes afterward belongs to the plugin's other skill, call-review.